An event ticketing company keeps one set of tool descriptions for its Claude API booking agent and uses it with two Claude models, one on the website and one in the box-office app. All tuning happened on the website's model, and the improved descriptions are about to go out to both.

A hill-climb (`/claude-api hillclimb`, iterating against a fixed eval) calls for a second-model check in this situation. The check applies when the tuned artifact will serve more than one model. The winning version is re-run once on each other model before it is recommended, and the report gives numbers per model.

The reason is that failures are model-dependent, so a win measured on one model doesn't transfer by default. Here the developer runs the winning descriptions once on the box-office model and reports its score next to the website model's.